An architect named Hyejin has written one caption about a finished library renovation. It reads well for LinkedIn but seems wrong for Threads and Pinterest, and she would rather not rewrite it for each place. She also wants to know who would be doing the rewriting.

With Hermoso Social Scheduler, a plugin in the Claude marketplace that publishes and schedules posts to a user's own connected accounts, she can ask Hermoso to fit one caption to each channel. The listing discloses the authorship: when a user makes that request, "that version is written by an AI model". The adapted captions are therefore AI-written text, not Hyejin's own wording. Since the listing says each post appears as a preview and runs only after approval, she can read every version before it goes out.